AirOps, a startup that helps marketing teams gain visibility in AI search, is reported in Anthropic's case study to have grown its revenue 5x and doubled its internal productivity in the year before the study was written. The same case study says that AirOps' timelines for moving from prototype to production were compressed from months to weeks after the company adopted the Claude Agent SDK, a collection of tools for building agents on top of Claude Code.